**Q: I'd like my Claude managed agent to fetch pages from just one section of a site, say `example.com/docs`. Can I put that in the fetch tool's allowlist?**

No. In Managed Agents (beta), domains listed for the `web_fetch` tool cannot include a path, and `/docs` is a path. The rule covers both list types on the `web_fetch` entry of the agent toolset: `allowed_domains`, the only hosts the tool can reach, and `blocked_domains`, the hosts it can never reach.

For `web_fetch` you would list `example.com` with nothing after the domain. This restriction is a difference from the Messages API, even though both APIs use identical field names. Review any entries that contain paths when moving a `web_fetch` configuration from Messages API requests to an agent toolset.